**From writing code to orchestrating agents**

Anthropic's 2026 Agentic Coding Trends Report identifies eight trends that it expects to define agentic coding in 2026. Agentic coding here means software work in which AI agents write code under human direction. According to the report, all eight trends converge on one central theme: software development is moving from an activity centered on writing code to an activity grounded in orchestrating agents that write code. The report attaches a condition to that shift. It happens while maintaining the human judgment, oversight and collaboration that ensure quality outcomes.

The second half of that theme rests on what the report says research shows. AI is a constant collaborator, yet using it effectively requires active supervision and validation. The report stresses that this holds especially in high-stakes work.

Routine tasks illustrate the point. In the report's account, more routine coding tasks can be delegated to AI, but humans are still reviewing the code. The report therefore declines to call the arrangement "fully delegated" and describes it as highly collaborative. It argues that the distinction matters in two places: in how organizations approach AI adoption, and in how they think about the evolving role of engineers.

The report closes with a statement of what it considers the key to success, which is understanding that "the goal isn't to remove humans from the loop—it's to make human expertise count where it matters most."